**Should you run self-hosted Claude Managed Agents on a machine with valuable data?**

A machine with anything worth protecting is the wrong place to try self-hosted Claude Managed Agents, because an agent's tools run in containers on the Docker host itself. Traffic to the server is plain HTTP. Port 8400 is published on the loopback address `127.0.0.1` alone by default, yet that is not a full guarantee: under some Docker Engine releases older than 28.3.3, other machines on the local network can connect to it too. These properties describe the Docker Compose stack, which is for development and not for production.